**`bundles.domains.delete` for Claude Tag (Anthropic TypeScript SDK, beta)**

`client.beta.organization.claudeTag.bundles.domains.delete` removes a domain from a Claude Tag bundle. Pass the `domainID` of the domain to remove, then a parameters object. The beta method sends DELETE /v1/organizations/claude_tag/bundles/{bundle_id}/domains/{domain_id}. Its return type is `BetaClaudeTagDeletedBundleDomain`, which differs from the `BetaClaudeTagBundleDomain` that `create`, `retrieve` and `update` return.

```ts
// DELETE /v1/organizations/claude_tag/bundles/{bundle_id}/domains/{domain_id}
// -> BetaClaudeTagDeletedBundleDomain
client.beta.organization.claudeTag.bundles.domains.delete(domainID, { ...params })
```